A founder of a small software company wants to reach business buyers by email, but she is nervous about a tool sending messages in her name without her seeing them first. She would also like the mail to come from her own inbox.

Meerko, a plugin listed on the Claude marketplace at claude.com/marketplace/plugins/meerko, addresses both concerns. Its listing calls it "the open-source outbound engine". According to that listing, Meerko finds B2B (business-to-business) leads, verifies their work emails, and sends email sequences from the user's own Gmail or Outlook account. It then sorts the replies and answers them. By default, every email waits for the user's approval, so under that default she approves each message before it goes out. She can add the plugin with the Add to Claude button on its marketplace page.